**Which errors should I handle when updating an external key?**

*My handler only looks at the HTTP status. Are there endpoint-specific codes, and where do they appear?*

Two specific codes exist for the Claude API's Update External Key endpoint (`POST /v1/organizations/external_keys/{external_key_id}`):

- `external_key_in_workspace_policy`, returned with HTTP status 400
- `sandbox_egress_restricted`, returned with HTTP status 403

Each code is the value of `error.details.error_code` in the response body, so have your handler read that field along with the status. These two are in addition to the general HTTP errors, which any method of the Claude API can return, so your code should cover those cases too.